**Q: Is there a place in Claude Science to read through all the code Claude ran, and can I tweak a cell and rerun it there?**

You can read it, but you can't change or run it there. Once Claude has run code with Claude Science, select **Notebook**, the book icon at the top of the chat. It shows the code step by step, together with its results and figures. That view doesn't allow editing or running code. To work with the code yourself, download it from there as a Jupyter notebook. In the new version of projects (beta), you reach **Notebook** from the thread's menu under **Claude Science** (or **More**).